A smoke alarm that never beeps might be working or might be dead. The developer of a knitting-pattern helper feels the same about any check that says her code leaves conversation history intact.

The `claude-api` skill in Claude Code addresses that doubt at the start of this subcommand:

```text
/claude-api preserved-thinking-migration
```

The subcommand deals with preserved thinking on the Claude Messages API, under which a `thinking` block is valid only while the `system` prompt, `tools` and earlier messages remain unchanged. Its first step, Scope, checks whether her integration is affected. It then sends three test requests to confirm that the API reports a deliberate edit.

Those three are real Messages API requests, billed at the model's normal rates. The skill states the cost and asks for her approval before it sends them. Find, Measure, Fix and Report follow.